# Worked Example: An MCP Version Mismatch and Retry

This example follows one request under Model Context Protocol (MCP) revision `2026-07-28`, where no handshake precedes the work. Every request names its own protocol version, and the server judges each request separately.

**Step 1: the client sends a request.** The request has `id` 1 and declares version `1900-01-01`.

**Step 2: the server refuses it.** The server does not implement that version, so it MUST respond with an `UnsupportedProtocolVersionError` that lists the versions it does support. The same duty applies whether the server has never heard of the version or knows it and has chosen not to support it. The response is a JSON-RPC error with code `-32022`:

```json
{
  "jsonrpc": "2.0",
  "id": 1,
  "error": {
    "code": -32022,
    "message": "Unsupported protocol version",
    "data": {
      "supported": ["2026-07-28", "2025-11-25"],
      "requested": "1900-01-01"
    }
  }
}
```

**Step 3: the client reads `data`.** The `requested` value repeats the rejected version, and `supported` holds the two versions this server accepts.

**Step 4: the client chooses.** It SHOULD pick a version from `supported` that it also implements and retry the request. If the client implements `2026-07-28`, it sends the request again declaring that version.

**The other outcome.** Suppose the client implemented neither `2026-07-28` nor `2025-11-25`. No mutually supported version would exist, and the client SHOULD then surface an error to the user.